Auto, the beta model router for the unified Claude experience, is turned on in Organization settings > Models. The people who enable it are admins at eligible Claude Enterprise organizations; not every organization is eligible. A model router here means a feature that picks the model and effort level for each new chat, and Anthropic announced this one in beta on December 14, 2026.